Code w/ Claude London 2026 was the event with which Anthropic brought its Code w/ Claude conference to Europe. It ran for two days and gathered builders, developers and founders for keynotes, breakout sessions and workshops with the teams building Claude. Anthropic published its recap, titled "Code w/ Claude London 2026: Rethinking how we build", on May 26, 2026.